# What a Claude Tag Bundle can reach on GitHub

A Claude Tag Bundle can grant Claude access to GitHub repositories at one of two levels: write access or read-only access. The Claude API reports these grants through a beta endpoint called Get Bundle Repositories:

```
GET /v1/organizations/claude_tag/bundles/{bundle_id}/repositories
```

The result names the repositories by their current names. Two kinds of access are omitted from it. One is access to the repositories of a personal account. The other is any access that Claude's GitHub App cannot use now.

A successful call returns a `BetaClaudeTagBundleRepositories` object, which has four fields:

| Field | Type | Content |
|---|---|---|
| `type` | `"bundle_repositories"` | Always this value |
| `bundle_id` | string | The Bundle's identifier |
| `repositories` | array of string | Repositories with write access |
| `read_only_repositories` | array of string | Repositories with read-only access |

The short field name is easy to misread. `repositories` is not the list of everything that the Bundle grants; it holds the write grants. The read-only grants are in `read_only_repositories`. A repository with write access is listed once, in `repositories`, and is not repeated among the read-only entries. A reader who wants both levels of access has to look at both arrays.

Both arrays follow the same conventions for spelling and order. Every entry is written the way GitHub spells it at present. Each list is sorted by code point after lowercasing, so capital letters in a name do not affect its position. An entry such as `acme/Billing` keeps its capital letter and sorts as though it were `acme/billing`, after `acme/api`.